**How to re-check integrations in the legal-clinic plugin**

The legal-clinic plugin in Anthropic's claude-for-legal repository records which integrations a law school clinic has available. That record is made by the cold-start-interview skill during Part 0, the opening stage of the professor's setup interview. Part 0 runs a supervising-attorney role check, then ethical preconditions, then integration availability. Only the third item needs repeating after an MCP connector is added or removed.

**Step 1. Run the skill with the narrow argument.**

```
/legal-clinic:cold-start-interview --check-integrations
```

**Step 2. Let the availability check run.** It covers Clio and document storage. The results go into the `## Available integrations` section of `~/.claude/plugins/config/claude-for-legal/legal-clinic/CLAUDE.md`. Nothing changes in the recorded role, ethical preconditions, supervision style or practice-area templates.

**Step 3. Read the marks.** The skill instructs Claude to use two of them:

- A ✓ is reported only when an MCP tool call actually succeeded.
- A ⚪ marks a connector that is configured but untested, and it comes with a one-line how-to for confirming it.

A declaration in `.mcp.json` is never enough for a ✓. The skill's stated reason is that reporting success on that basis "misleads users into thinking something is wired up when it isn't."

**Step 4. Know the skill's other uses.** Re-checking integrations is one of four occasions the skill is intended for. The others are a fresh install, a CLAUDE.md that still contains placeholders, and redoing the setup, which takes the `--redo` argument.